# One-off and weekly Claude Code reports compared

The anthropics/claude-code-monitoring-guide repository shows two ways to have Claude write a productivity report from Claude Code metrics and Linear data: a single command with the metrics written in, and a script for weekly automated reports.

**What they share.** Both call `claude -p` with a prompt that uses the Linear MCP, Claude Code's integration with Linear. The guide lists configuring that server as a prerequisite:

```bash
claude mcp add linear -s user -- npx -y mcp-remote https://mcp.linear.app/sse
```

**The one-off command.** Here the metrics are JSON text inside the prompt. The sample object reports `claude_code_sessions`, `total_cost`, `pull_requests`, `avg_session_duration`, `top_users` and `cost_per_pr`. It also has `token_usage` for input and output tokens and their costs, `tool_usage` with counts for Edit, MultiEdit, Write, Read and Bash, and `tool_acceptance_rates` for Edit, MultiEdit and Write. Its values are samples, meant to be changed to fit a team's actual telemetry data.

**The weekly script.** The template `weekly-report.sh` gathers its metrics from Prometheus, which is part of the guide's telemetry setup:

```bash
#!/bin/bash
# weekly-report.sh

# Gather metrics from Prometheus
METRICS=$(curl -s "http://localhost:9090/api/v1/query?query=..." | jq '...')

# Generate report
claude -p "Using the Linear MCP, analyze our team's velocity... $METRICS ..."
```

In this script `curl -s` queries `http://localhost:9090/api/v1/query`, `jq` filters the response, and the result lands in the variable `METRICS`, which is then inserted into the prompt as `$METRICS`. The Prometheus query and the `jq` filter are both left as `...` placeholders, and the prompt text is abbreviated in the same way.